Speech bubbles are what a comic-translation tool asks Claude to locate, and its developer wants to shrink each page before upload by exactly the right amount. The right amount depends on the model's resolution tier, so check the tier first. Then pass its limits to Anthropic's reference Python helper, which computes the size Claude would resize to:

```python
import math

def resized_size(width, height, max_edge=1568, max_tokens=1568):
    def fits(w, h):
        return (
            math.ceil(w / 28) * 28 <= max_edge
            and math.ceil(h / 28) * 28 <= max_edge
            and math.ceil(w / 28) * math.ceil(h / 28) <= max_tokens
        )

    if fits(width, height):
        return (width, height)
    if height > width:
        resized_h, resized_w = resized_size(height, width, max_edge, max_tokens)
        return (resized_w, resized_h)
    aspect_ratio = width / height
    lo, hi = 1, width
    while lo + 1 < hi:
        mid = (lo + hi) // 2
        if fits(mid, max(round(mid / aspect_ratio), 1)):
            lo = mid
        else:
            hi = mid
    return (lo, max(round(lo / aspect_ratio), 1))

resized_size(1075, 1520)                                  # standard tier
resized_size(1075, 1520, max_edge=2576, max_tokens=4784)  # high-resolution tier
```

The defaults, `max_edge=1568` and `max_tokens=1568`, describe the standard tier. A high-resolution-tier model needs `max_edge=2576` and `max_tokens=4784`. Here `max_edge` caps each side in pixels, and `max_tokens` caps visual tokens, one per 28×28 patch.